**Ways to attach a file to a Claude conversation**

An image already copied to your clipboard can simply be pasted into Claude. A file on your device can be dragged straight into the chat window and dropped there. To browse for files instead, use the menu route: click "+" at the lower left of the chat box, pick "Add files or photos", select what you want from your device, and finish by clicking "Open".